Long turns are a thin tail in coding-agent work, judging by Anthropic's internal repository-task measurements. Claude Opus 5.5's longest was about 61,000 tokens, and 0.56% of its turns passed 16,384. For Claude Fable 5.1 the share was 0.46%, with 2 of 14,331 turns above 64,000 and one reaching 128,000. Claude Fable 5.2 went long most often: 303 of 17,750 turns (1.7%) passed 16,384 and 7 passed 64,000, counting canceled attempts that were rerun. All of these distributions were taken with the output cap set to 128,000 tokens.